**Before I design a zoom-in tool from scratch, has Anthropic published one?**

*I'm adding chart analysis with Claude Fable 5.1 and would rather adapt an example than guess at the definition.*

Yes. The crop tool recipe in the Claude cookbook contains a working definition of an image-cropping tool: https://platform.claude.com/cookbook/multimodal-crop-tool. Such a tool returns a selected region of an image, cropped and enlarged, so Claude Fable 5.1 can look at particular details more closely on inputs like dense charts. It is the lighter option for cases where running a container costs too much overhead. To get the full vision benefit, run Claude Fable 5.1 as an agent with a container that holds the raw images or videos and basic image-processing libraries such as PIL and OpenCV.